**Leaving a Claude tool run once your code has seen enough**

Your application may get what it needs partway through a tool-use conversation, for example when Claude's message first contains some text. You don't have to keep going until Claude stops calling tools. The beta SDK tool runner is consumed as an iterable, so the language's own `break` statement ends it. Here `$runner` is a PHP tool runner, and `break 2` exits both nested loops:

```php
foreach ($runner as $message) {
    foreach ($message->content as $block) {
        if ($block->type === 'text') {
            echo $block->text, "\n";
            break 2;
        }
    }
}
```